# Worked example: a developer brings her context to Claude

Priya has used another AI service for her coding work and now has a Claude Pro plan with the new memory experience, the improved version of memory from chats. She wants Claude to know her tools and her response preferences.

In Claude Desktop she opens **Settings > Your Claude** and selects "Start import." In the older Settings layout the starting point would be **Settings > Memory**. The import flow shows a text box and Anthropic's recommended prompt, which she sends to her old service:

```text
I'm moving to another service and need to export my data. List every memory you have stored about me, as well as any context you've learned about me from past conversations. Output everything in a single code block so I can easily copy it. Format each entry as: [date saved, if available] - memory content. Make sure to cover all of the following — preserve my words verbatim where possible: Instructions I've given you about how to respond (tone, format, style, 'always do X', 'never do Y'). Personal details: name, location, job, family, interests. Projects, goals, and recurring topics. Tools, languages, and frameworks I use. Preferences and corrections I've made to your behavior. Any other stored context not covered above. Do not summarize, group, or omit any entries. After the code block, confirm whether that is the complete set or if any remain.
```

Priya sends it unchanged, although the prompt can be edited to leave out sensitive information before anything is imported. The old service returns one code block and confirms that the list is complete. Because that service can generate files, she also asks it for a Markdown export and saves the file for her records.

Back in Claude, she pastes the text and clicks "Add to memory." Claude stores the key information as separate entries. Imports are experimental and Claude may not always incorporate imported memories, so she reviews the entries in the memory panel.